Once todos exist in a Claude Agent SDK session, Claude has a way to review them as well as create and update them. Reading back the whole list is the job of `TaskList`, and looking up everything about a single task is the job of `TaskGet`. A session on a model other than Claude Opus 4.7, Claude Sonnet 4.6, Claude Haiku 4.5 or an earlier one lacks these tools until it opts in, for example by setting `CLAUDE_CODE_ENABLE_TODO_TOOLS=1` in the `env` option.